Translating a working Claude API call into HCL (Terraform's configuration language) field by field can produce the wrong structure, because the beta Anthropic Terraform provider may shape its arguments differently from the API's request bodies. Arguments should come from the resource's page on the Terraform Registry instead. An agent's tools show the difference: each entry of `tools` is keyed by tool type, as in this one for `agent_toolset_20260401`:

```hcl
{ agent_toolset_20260401 = {} }
```